HIPAA readiness, turned on in a separate organization, is where workloads with protected health information (PHI) run when a company with a Business Associate Agreement (BAA) adopts Enterprise Frontier Safeguards (EFS, in beta) on Claude Platform. There is one exception. If the BAA coverage relies on Legacy Zero Data Retention (ZDR), PHI workloads run in the Legacy ZDR workspace, inside an organization without the no-PHI record (Anthropic's record that an organization doesn't process PHI). The HIPAA Implementation Guide at https://trust.anthropic.com/resources helps a company check what its BAA covers.